To learn what share of your Claude use went to each subject, look at the section of the monthly recap titled "What you used Claude for." Every theme or topic there carries a percentage and a short description, although the recap is designed not to itemize sensitive or distress-related topics that way. For a description in words, read the headline and paragraph that open the recap. They avoid generic praise and refer to the real work and themes in your conversations. Seeing either part requires memory to be on and a Free, Pro, Max, or Ultra plan.